**Which Claude model IDs work with Enterprise Frontier Safeguards for customers?**

Sixteen models are supported when you offer Enterprise Frontier Safeguards (EFS) to your customers. EFS, in beta for this use, stores customer safety data in a bucket held by you or the customer. By family, the IDs are:

- Fable: `claude-fable-5-2`, `claude-fable-5-1`, `claude-fable-5`
- Opus: `claude-opus-5-6`, `claude-opus-5-5`, `claude-opus-5`, `claude-opus-4-8`, `claude-opus-4-7`, `claude-opus-4-6`, `claude-opus-4-5-20251101`
- Sonnet: `claude-sonnet-5-6`, `claude-sonnet-5-5`, `claude-sonnet-5`, `claude-sonnet-4-6`
- Haiku: `claude-haiku-5-5`, `claude-haiku-4-5-20251001`

Only two entries in that list carry a date suffix: `claude-opus-4-5-20251101` and `claude-haiku-4-5-20251001`.